Phase 4 of "Optimization Function Selection," Skill 3 of the scientific-problem-selection skill in Anthropic's bio-research plugin (in the knowledge-work-plugins repository), covers alternative or custom metrics for judging a project's impact. It applies when the three standard frameworks of basic science, technology development and invention don't fit. Four situations call for proposing a custom metric: the work addresses a specific underserved need, standard metrics miss its core value proposition, it belongs to an emerging area without established norms, or it crosses traditional boundaries.